`promptfooconfig.yaml` is described as the heart of the evaluation setup in the claude-cookbooks summarization guide from Anthropic. The file configures Promptfoo and defines four sections: prompts, providers, tests and output. The last of these, output, specifies the format of the evaluation results and the location where they are written. Promptfoo supports various output formats.